**Q: Numbers only, please: what did Claude change for Cox Communications' sales leads and call prep?**

Three changes were reported in the June 29, 2026 Claude case study on Cox Communications. The cost of validating and enriching sales leads fell by 86%. Accuracy in that work went from 18% to 97%. The preparation a seller does before a sales call dropped from hours to minutes. The case study gives the first two as percentages, while the prep-time result is stated only in those general units. All three came out of the effort by Cox, a United States broadband provider, to rebuild its marketing and sales with Claude and Accenture.